**I already connected my Google account to Claude. Why is the side pane in Claude Desktop asking me to log in to Google a second time?**

The connector and the pane do different jobs. The Google Docs, Sheets, or Slides connector is what lets Claude change your file, while the pane beside the chat needs a Google session of its own to display that file. Sign in there with the same Google account that you connected to Claude. If the accounts differ, Claude tells you and offers to switch. On Claude on the web, the pane uses the Google account already signed in to your browser.